**Reference: tool names in the Speko plugin**

Speko is a voice AI platform, and its plugin in the Claude marketplace lists the tools that it makes available to Claude. A tool is a named action that Claude can invoke through a plugin. The names below use dotted prefixes and fall into three groups.

**Access**

Connecting Speko takes a single OAuth sign-in. No API keys are pasted, and signing up with Google or GitHub works within the flow. The tools under `agent_access` include:

```
agent_access.oauth_grant.revoke
agent_access.overview
```

**Agent management**

An agent here is a voice agent, one that makes or takes phone calls. Tools for managing agents include:

```
agents.apply_prompt_fix
agents.apply_stack_fix
agents.calls.list
agents.config_structure.get
agents.create
agents.delete
agents.deploy
agents.duplicate
agents.get
agents.graph.get
agents.graph.replace
```

**Evaluation**

The evaluation tools are nested one level down, under `agents.evals`. They include:

```
agents.evals.character.set
agents.evals.create
agents.evals.delete
agents.evals.generate
agents.evals.list
agents.evals.run
agents.evals.runs.list
agents.evals.runs.suggest_fix
agents.evals.suggest_prompt_fix
agents.evals.trends.get
agents.evals.update
```

**Reading the names**

Some names are easy to confuse. The management group and the evaluation group each have a `create` and a `delete`, so the prefix tells them apart: `agents.create` is a different tool from `agents.evals.create`. The singular `agents.evals.run` is likewise separate from the tools under the plural `runs`, which are `agents.evals.runs.list` and `agents.evals.runs.suggest_fix`.

Fixes appear in two places. The tools that have "suggest" in their names are evaluation tools, namely `agents.evals.suggest_prompt_fix` and `agents.evals.runs.suggest_fix`. The tools that have "apply" in their names sit directly under `agents`, namely `agents.apply_prompt_fix` and `agents.apply_stack_fix`.